An agent in Claude Managed Agents can stop for different reasons: its session hit the budget cap, it needs a `user.tool_confirmation` or `user.custom_tool_result` before going on, or it simply awaits the next `user.message`. All of these show up under one session status, `idle`. Because the status alone does not separate them, a client reads the `stop_reason` that comes attached to learn the cause.